To stop shadowing readline's forward-char key, Claude Code 2.1.83 moved "stop all background agents" off `Ctrl+F` and onto `Ctrl+X Ctrl+K`. For opening the external editor, the release kept `Ctrl+G` and added a second way in, `Ctrl+X Ctrl+E`. Recovering when Cmd+K leaves the UI partially blank is the job of `Ctrl+L`, which in 2.1.83 began clearing the screen and forcing a full redraw; emptying the prompt input is done with double-Esc or `Ctrl+U`. Users who want different keys can edit `~/.claude/keybindings.json`, where two actions became rebindable: `chat:killAgents` and `chat:fastMode`.